**Q: Weird one. After upgrading from Claude Sonnet 5 to 5.6, brief status lines still appear between tool calls, but the longer ones vanished from our chat window. Where did they go?**

They moved to a different block type. Claude Sonnet 5 returns progress updates (what the model writes between tool calls) in `text` blocks, as do Claude Sonnet 4.6, Sonnet 4.5, Sonnet 4, Haiku 5.5 and Haiku 4.5. On Claude Sonnet 5.6, an update longer than a sentence or two arrives in a `thinking` block, which has no text by default. An interface that showed updates with `between_tools` on Claude Sonnet 5.5 loses them too.

Set `display` in the thinking configuration to `"summarized"`, or to `"updates"` with the `thinking-display-updates-2026-08-18` beta header, and render non-empty `thinking` blocks as well.